Manual setup of the Claude Code GitHub Action means installing the Claude GitHub App, adding the authentication secret, and copying the workflow file into the repository yourself, without the `/install-github-app` command. It suits three situations: you don't run Claude Code locally, the command fails, or you want full control of the workflow files. It requires admin access to the repository.